**`VIDEO_SINGLE_INDIVIDUAL_STREAM` in Zoom RTMS**

`VIDEO_SINGLE_INDIVIDUAL_STREAM` is the Zoom RTMS video mode for receiving one participant's video. The RTMS troubleshooting guide in the Zoom plugin from Anthropic's knowledge-work-plugins repository lists five steps:

1. Open the video media socket with `VIDEO_SINGLE_INDIVIDUAL_STREAM`.
2. Handle `PARTICIPANT_VIDEO_ON` / `PARTICIPANT_VIDEO_OFF`, which show whose camera is available.
3. Choose one `user_id`.
4. Send `VIDEO_SUBSCRIPTION_REQ`.
5. Wait for `VIDEO_SUBSCRIPTION_RESP`.

Only one participant stream is supported at a time, and a newer subscription overrides the previous participant stream.